Data controls API is the name of a beta interface added on November 24, 2026 for projects on Google Cloud's Agent Platform. It sets which Cloud Storage buckets and which Cloud KMS keys Enterprise Frontier Safeguards (EFS), Anthropic's Zero Data Retention offering for eligible organizations, uses for the project. Setting either a key or a bucket needs Anthropic's approval.